A podcast producer named Dele asks his assistant to fetch a clip. The helper program returns a sound recording, his code silently skips it, and Claude is sent nothing that shows a clip came back.

Dele's helper is a Model Context Protocol (MCP) server. The MCP client tutorial for TypeScript (TypeScript MCP SDK 2.0.0 or higher, model `claude-haiku-5-5`) avoids silent loss when converting tool results for the Anthropic Messages API. Text, supported images and text resources are passed on. Every other block, audio included, is replaced with a short text placeholder in the last branch of the conversion:

```typescript
} else {
  content.push({
    type: "text",
    text: `[unsupported result type: ${block.type}]`,
  });
}
```

Here `block` is one item of the tool result and `content` is the array sent back. The recording itself still does not reach `claude-haiku-5-5`, but the placeholder lets the model know something was there.